# Footer and Inline Comments in Confluence: A Comparison

The Confluence Cloud REST API reference in the confluence-api skill, part of Anthropic's claude-tag-plugins repository, divides Confluence comments into two types. A footer comment belongs to the page-level thread at the bottom. An inline comment is anchored to highlighted text and is created from the editor.

| | Footer | Inline |
|---|---|---|
| Position | Thread at the bottom | Attached to highlighted text |
| Collection | `/api/v2/footer-comments` | `/api/v2/inline-comments` |
| One comment | `GET/PUT/DELETE /api/v2/footer-comments/{id}` | `GET/PUT/DELETE /api/v2/inline-comments/{id}` |
| Replies | `GET /api/v2/footer-comments/{id}/children` | `GET /api/v2/inline-comments/{id}/children` |
| On one page | `GET /api/v2/pages/{id}/footer-comments` | `GET /api/v2/pages/{id}/inline-comments` |

**Creating.** A `POST` to `/api/v2/footer-comments` carries a `body` and exactly one parent field, chosen from `pageId`, `blogPostId`, `parentCommentId`, `attachmentId` and `customContentId`. A `POST` to `/api/v2/inline-comments` includes an extra object:

```
inlineCommentProperties: {"textSelection","textSelectionMatchCount","textSelectionMatchIndex"}
```

The reference also states a limit on inline comments: the API can read them and reply to them, but it can't anchor a new selection.

**Updating.** An edit to a footer comment must name the next version number, so the `PUT` body has this shape:

```
{"version":{"number":<version you read + 1>},"body":{...}}
```

**Filtering.** The listing of a page's inline comments accepts a `resolution-status` parameter whose values are `open`, `resolved` and `dangling`.

**Shared ground.** The two types meet at content properties, the arbitrary JSON that can be attached to Confluence content. A single prefix, `/comments/`, covers the properties of both footer and inline comments. It follows the same pattern that pages use, as do `/blogposts/`, `/attachments/`, `/spaces/`, `/custom-content/`, `/whiteboards/` and `/databases/`.